Jonas runs a home computer that serves coding sessions to his phone. One evening his internet provider had an hour-long outage. The computer stayed awake throughout, yet when the connection returned his sessions were unreachable and the process in the terminal was gone.

He had started Claude Code's Remote Control in server mode, the mode that serves sessions to claude.ai/code and the Claude mobile app from a single process. When the machine is awake but can't reach the network, Claude Code in server mode gives up after roughly 10 minutes and the `claude remote-control` process exits. An hour offline is well past that point.

Waiting won't bring the sessions back, because no process is left to reconnect. Jonas has to restart the server on that computer once the network works again. The 10-minute figure applies to server mode; interactive sessions handle outages differently.